Checking a reported p-value or mean takes both the number the authors printed and the data it was computed from. For that reason, someone who asks Claude in Claude.ai to verify a paper's statistics uploads the paper itself together with its raw or supplementary data files. A typical pairing is a PDF of the published manuscript and one or more XLSX spreadsheets of data.